# Troubleshooting: Claude Code auto mode keeps asking for approval behind a gateway

**Symptom.** In auto mode, the terminal shows:

```text
Auto mode can't check actions in this session, so this one needs your approval
```

On v2.1.337 or later, the VS Code panel and the Desktop Code tab ask for approval as well.

**Cause.** Auto mode relies on a classifier to check actions before they run. Two conditions hold together here: the server-side checks aren't reaching your session, and the API has stopped accepting the classifier requests that Claude Code sends as a fallback. As a result, you approve most of the actions that auto mode would have checked, or they are denied.

**Fix, on v2.1.337 or later.**

1. Have the LLM gateway pass the server's checks through.
2. Remove `CLAUDE_CODE_AUTO_MODE_SERVER=0` if you set it. Remove `CLAUDE_CODE_DISABLE_EXPERIMENTAL_BETAS=1` too if your gateway doesn't need it. Either variable can turn the server's checks off.
3. Restart Claude Code.

**What doesn't help.**

- Running `/clear` isn't enough, because the fix needs a restart.
- Setting `CLAUDE_CODE_AUTO_MODE_SERVER=0` leaves the prompts and denials in place.
- Pressing **Enter** at the classifier charge notice (the one saying "this session isn't eligible") doesn't end the prompts.

**Cautions.** Accept edits mode, which Claude Code may offer as an alternative, performs no safety check. Before February 16, 2027, `CLAUDE_CODE_DISABLE_EXPERIMENTAL_BETAS=1` switches the server's checks off when `CLAUDE_CODE_AUTO_MODE_SERVER` is unset, apart from the exceptions documented for disabling pre-release capabilities.